**Review of a plan to close down a shared Claude project**

The plan under review concerns a Claude project on a Team or Enterprise plan, and each step is followed by a reviewer comment.

*Step 1: "Archive the project so the former collaborators lose access."*
Archiving won't do that. It neither resets sharing permissions nor removes members. Members, permission levels, and project knowledge are all preserved, and unarchiving restores them exactly as they were. Revoking access means removing the person in the project's sharing settings, either before or after archiving.

*Step 2: "Ask whoever is on the project to remove them."*
Name someone with "Can edit" permissions for this job. For a private project, that member opens the project's "Share" menu, clicks the role to the right of the person's name, and selects "Remove access." The person can then no longer reach the project or its content.

*Step 3: "The project is public, so rebuild it as a private one."*
Rebuilding is unnecessary, because the creator can change visibility at any time. Open the project, click "Share" to the right of its name, click "Everyone at [your organization]" under General access, and select "Only people invited." The reverse selection makes it public again, provided public projects are enabled for the organization.

*Step 4: "Deal with the chat link sent out earlier."*
The plan should say which outcome it wants. A shared chat is a snapshot. To disable its direct link, open the chat's "Share" menu, click the visibility dropdown, and change "Shared" to "Private." To bring newer messages into the snapshot, click "Update" beside "New messages since last shared."